Exempting a private subnet from the proxy by writing `10.0.0.0/8` doesn't work, because CIDR ranges are unsupported and each IP address is compared literally. Adding `*` to a comma-separated list doesn't work as a wildcard either. An asterisk has its effect, turning the proxy off entirely, only when it is the complete value. These matching rules govern `NO_PROXY` as read by the Claude Code engine, the agent that runs sessions in Claude Desktop on 3P.